A pooled group budget (beta, Claude Enterprise plans) is a shared monthly amount for a group, and it works together with each member's own monthly spend limit. Every request that a member sends counts against both amounts. The member is stopped when their own limit runs out, or when every pooled budget they can use is used up, which matters for someone who belongs to several groups with pooled budgets.